On a first run the Pinecone index should not exist yet, while on a later run it may already be there. The Claude Cookbook's Python notebook of March 14, 2024, which builds a Claude RAG (retrieval-augmented generation) agent with LangChain v1 and pinecone-client 3.1.0, covers both cases by checking names first. `pc.list_indexes().names()` on the client `pc` supplies the existing names, and `pc.create_index` runs only if "claude-3-rag" is absent:

```python
index_name = "claude-3-rag"
if index_name not in pc.list_indexes().names():
    pc.create_index(index_name, dimension=len(vec[0]), metric="dotproduct", spec=spec)
```

The dimension comes from a sample embedding, `vec[0]`, and `spec` sets cloud and region.